In a Go pest-control advice chat, each turn of one conversation is first refused by the requested Claude model and then answered by the backup. The logs show nothing unusual.

The requests lack a fallback state. In client-side fallback (beta), the state remembers which entry of the fallback list took over. When none is passed, each request begins again at the model that was requested. The Python, TypeScript, C#, Java, PHP and Ruby SDKs log one warning about this, but Go logs none, so the omission is silent there.

Create a state for the conversation and attach it to each request that goes through `betafallback.BetaRefusalFallbackMiddleware()`:

```go
state := &betafallback.BetaFallbackState{}
opt := betafallback.WithBetaFallbackState(state)
```

Requests that share `state` then start at the entry that took over.